A backend developer has cloned Anthropic's browser-use-demo quickstart, added her API key to `.env`, and plans to edit the code all afternoon. She wants to start it in a way that picks up her edits as she saves them. The demo runs with Docker Compose, and there are two commands. The standard start is:

```bash
docker-compose up --build
```

For development with file watching, which auto-syncs changes, she adds one flag:

```bash
docker-compose up --build --watch
```

The second form suits her afternoon of editing. The README labels the first command "For production use", yet its safety notes state that the demo is not for production use and is for learning and development purposes only.